By moving her backend to a US data center, the maker of a knitting pattern explainer hoped the model would run in the United States too. Her Messages API requests say nothing about location, so they use `"global"`, the default unless the workspace sets another. Under `"global"`, inference may run in any available geography for the best performance and availability.

The control she needs is the `inference_geo` parameter on `POST /v1/messages`, supported on Claude 4.6 and later models. Its only other value, `"us"`, confines inference to US-based infrastructure. With the Python SDK:

```python
client = anthropic.Anthropic()

response = client.messages.create(
    model="claude-opus-5-6",
    max_tokens=1024,
    inference_geo="us",
    messages=[{"role": "user", "content": "Explain a cable cast-on."}],
)
```

US-only inference costs 1.1x the standard rate on input tokens, output tokens, cache writes and cache reads, while `"global"` keeps standard pricing.